Unrelated changed files in a pull request can be the sign of a stale base, and rebasing onto the current base before requesting review avoids them. The branch a PR should target is the repository's default one. That is `main` in the public repository, but its name should not be assumed anywhere else; running `gh repo view --json defaultBranchRef` reveals it. Both rules come from `CLAUDE.md`, the guide for contributors to anthropics/anthropic-sdk-typescript.